On Windows, `claude-security --tui` takes `--no-sandbox` where other systems take `--provider`:

```
claude-security --tui --no-sandbox
```

A Claude Security scan on Windows has no sandbox, and the agents that carry it out run commands with the same access as the user. For that reason the plugin's TUI.md places a warning ahead of the start steps, telling users to read the trust model in SECURITY.md first.